**Q: Ever since I added a code intelligence plugin to Claude Code, `rust-analyzer` has been eating my memory. Why, and what can I do about it?**

Language servers such as `rust-analyzer` and `pyright` index the whole project, which is where the memory goes. The fix in Claude Code is to turn off the code intelligence plugin that connects to the language server. Inside a session, type this at the Claude Code prompt and replace the placeholder with the plugin's name:

```text
/plugin disable <plugin>
```

With the plugin disabled, rely on Claude's built-in search tools in place of the language server.